**`Permission prompt tool returned an invalid result` with large inputs**

The Claude Code error `Permission prompt tool returned an invalid result` can be tied to input size. If it comes only with inputs of about 40 KB or more, the tool passed to `--permission-prompt-tool` should not copy the input into `updatedInput`, the field an `allow` answer uses to change the input, or into a deny's `message`. To change an input that large, raise the prompt tool's output limit.